**A demo that turns a topic into a PDF report with charts**

Someone who wants to see several agents cooperate on research, ending in a comprehensive PDF report with data visualizations, can look among the Claude Agent SDK demos. One Python example there splits the work across specialized subagents, which are helper agents that each handle a delegated task, and it accepts any topic. Its name is the Multi-Agent Research System, and it is the `research-agent` demo of the `anthropics/claude-agent-sdk-demos` repository.